The Admin API's Get Workspace endpoint accepts the `wrkspc_` ID that a Claude API response reports in its `anthropic-workspace-id` header. Call it with an Admin API key and inspect the name in the result. If the ID belongs to the organization's default workspace, the workspace comes back with `"name": "Default"`.